**My async tools are read-only web scrapers. Does output safety even apply to me?**

It does. For async tools on the Claude Messages API, which let your app answer a slow call at once and send the result later, safe output handling is relevant in two situations: when tools return text from outside your control, and when a tool takes a risky step. Scraped pages are text that you don't control, so the first situation describes your tools even though they change nothing.

The stakes are highest in the second situation, with steps like a deploy or a payment. In either case, work out how you'll handle async tool output before you build. Anthropic's guide "Handle async tool output safely" is the one to read first.